# Which plugin call do I need? Organization plugins and marketplaces in the Anthropic Python SDK

Two neighboring resources in the Anthropic Python SDK deal with an organization's plugins: `client.organization.plugins`, addressed by `plugin_id`, and `client.organization.plugin_marketplaces`, addressed by `marketplace_id`. Choose by what you hold and what you want back. `**params` marks additional keyword parameters.

**You have a plugin ID and want its shares.** Call `client.organization.plugins.shares.list(plugin_id, **params)`. The request is GET /v1/organizations/plugins/{plugin_id}/shares, and the answer is a `SyncPageCursor[PluginShare]`. Shares hang off the plugin, so a marketplace ID is the wrong input.

**You want every marketplace.** Use `client.organization.plugin_marketplaces.list(**params)`, which issues GET /v1/organizations/plugin_marketplaces and returns `SyncPageCursor[PluginMarketplace]`.

**You want to read one marketplace.** `retrieve(marketplace_id, **params)` performs GET /v1/organizations/plugin_marketplaces/{marketplace_id} and yields a `PluginMarketplace`.

**You want to change one marketplace.** `update(marketplace_id, **params)` sends a POST to that same path and also yields a `PluginMarketplace`.

**You want a validation report.** Two methods produce a `PluginMarketplaceValidationReport`, and neither has `marketplace_id` as a positional argument:

| Method | Request |
|---|---|
| `validate_archive(**params)` | POST /v1/organizations/plugin_marketplaces/validate_archive |
| `validate_repository(**params)` | POST /v1/organizations/plugin_marketplaces/validate_repository |

Because the two validation methods return the same type, one function can process reports from either:

```python
def validate(client, from_archive, **params):
    marketplaces = client.organization.plugin_marketplaces
    if from_archive:
        return marketplaces.validate_archive(**params)
    return marketplaces.validate_repository(**params)
```